If you suspect that a setting is hiding `/ship`, Claude Code's pull request command, start by finding out which settings the session loaded. Outside the Desktop app, the `Setting sources` line in the output of `/status` lists them. An administrator has to make any change to managed settings. In every settings file that is your own, delete two things: any `ship-local` entry under `skillOverrides`, and the `disableBundledSkills` setting.